Tomasz maintains a repository with two kinds of Kotlin files. Most of them end in `.kt`, and a handful end in `.kts`. Before adding language support to Claude Code, he wanted to know whether both kinds would be covered or only the first.

Both are covered by the Kotlin LSP plugin for Claude Code. Its listing in the Claude plugin marketplace names two file types: Kotlin source files, which use the `.kt` extension, and Kotlin script files, which use `.kts`. For each, the plugin provides code intelligence that the listing calls "IDE-quality." That phrase is the listing's own description, and it appears alongside the statement that the plugin leverages technology from IntelliJ IDEA.

For Tomasz, one plugin handles the scripts as well as the sources. It activates automatically on Kotlin files after the Kotlin LSP CLI is installed.